`StorefrontBackend` and `MerchantBackend` are the two backend interfaces in Claude Commerce Agents, Anthropic's GitHub repository anthropics/commerce-agents. Their job is to translate a business's own systems into the records that the repository's two agents read: a shopping agent embedded in an app for customers, and a merchant agent that staff use for back-office work. The contract for each role is written in the method docstrings of its `backend.py` and `types.py`. Both the retail example and the telecom example show the whole arrangement running.